Turning a confirmed set of parameter values into a CAD variant takes five steps in Anthropic's Claude for Manufacturing plugin. Claude opens the base model in read-only mode, saves it as a new document or named configuration for the variant, applies the values, verifies them, and checks that the base has not moved. The steps repeat for each parameter set, a single variant at a time. The design-space-explore skill runs generation this way, taking the sequence from the file `adapt-prior-model.md`.